**Q: Is Brex building its Claude features on its own, or with partners? And is the plan just to automate more tasks?**

A: Brex, the financial platform that combines corporate cards, spend management, banking and travel, works closely with two partners on this: Anthropic, which makes Claude, and Amazon Web Services (AWS), whose Amazon Bedrock service Brex uses to deploy it. Anthropic's customer case study on Brex says the companies are working together to expand the Claude-powered capabilities in Brex's spend management product. On your second question, the ambition is larger than automating more tasks. The case study describes Brex's vision as going beyond simple automation toward a new paradigm, one in which AI guides finance operations.